Someone in the UK who wants to find a local tradesperson, or book a job at a fixed price, can do it without leaving Claude. The plugin that makes this possible is called Checkatrade. It appears in the Claude marketplace at claude.com/marketplace/plugins/checkatrade, where the listing summarises it as "Find trusted local tradespeople and book fixed-price jobs — without leaving Claude."